**The Cowork HR and Operations plugins**

The HR plugin for Anthropic's Cowork supports people operations across the employee lifecycle. Its range runs from drafting offer letters and building onboarding plans to writing performance reviews and running compensation analyses. The Operations plugin handles core business operations instead, including process documentation, vendor evaluations, change request tracking, and runbook creation. Both are pre-built plugin templates that Anthropic announced on February 24, 2026.